Rafael leads a data engineering group. He wants Claude to start work in his team's Slack channel on a different model from the one the rest of the company gets, and he asks the administrator how.

Claude Tag, which is Claude working in a team's Slack channels, has a `Model` setting on the General tab of each workspace's and each channel's page. It determines which model new sessions begin on. The choices are limited to the models that the organization allows for Claude Code.

The administrator opens the page for Rafael's channel and picks the model there. Workspaces and channels that have no choice of their own take their parent's value, so the other channels are left as they were. To change the model at the organization level, the administrator would use the `Model` row on the main Claude Tag page.